**No repository option for cloud sessions (Claude Code 2.1.318)**

No repository is an option for cloud sessions, listed as new in the Claude Code 2.1.318 changelog. Choosing it lets a cloud session begin without the user picking a repository. The entry states this for cloud sessions that run on an Anthropic-hosted environment.